**The audience of an agent's access token**

The audience of a token issued for a workload authorization grant (a JWT signed by a self-hosted Claude Managed Agents deployment) must be one that only the MCP server in `resource` accepts. Such tokens are short-lived bearer tokens, issued with no refresh token. When the same authorization server also issues the deployment's single sign-on tokens, its administrator gets the `audiences` of the deployment's `auth.issuers` entry and keeps them out of agents' tokens. Without that step, an MCP server could call the deployment's API.